**Four ways to examine a slash command that runs bash: a comparison**

A Claude Code slash command can embed shell commands with the !` syntax. The testing guide in the plugin-dev plugin's command-development skill (GitHub repository anthropics/claude-plugins-official) offers four procedures that apply to such a command. The first two concern bash specifically, and the last two concern the performance of any command.

| Procedure | Method | Focus |
|---|---|---|
| Edge cases | Embed failing or unusual commands | Failures, empty output, very large output |
| Debugging | Inspect the file, run the command manually | Bash that does not execute |
| Response time | `test-command-performance.sh` | Average time and variance |
| Resource usage | Two terminals | Memory, CPU, process count |

Edge-case testing supplies difficult input on purpose. Three of the suggested commands might fail, two produce empty output, and the last prints a million lines:

```markdown
!`exit 1`
!`false`
!`command-that-does-not-exist`
!`echo ""`
!`cat /dev/null`
!`yes | head -n 1000000`
```

Debugging begins from a symptom instead. When bash commands are not executing, the author checks the `allowed-tools` frontmatter field, uses grep to verify the !` syntax in the command file, and tests the underlying command manually.

The response-time script repeats five runs and captures each start with `date +%s%N`, leaving the invocation and the end time to the tester. Its acceptable threshold is under 3 seconds, a figure given for fast commands.

Resource testing is live observation. The tester executes the command while these two terminals are open:

```bash
# In terminal 1:
claude --debug

# In terminal 2:
watch -n 1 'ps aux | grep claude'
```